A freelance bookkeeper serves one client whose ledgers live in OneDrive and another who uses Google Drive. She wants to know whether she can link each account, check that a link is in place, and remove it when an engagement ends. Rockhopper MCP, listed in the Claude marketplace, works on files enrolled in a Rockhopper workspace from Microsoft OneDrive, SharePoint or Google Drive, and it includes a matching set of three account-linking tools for each provider. For Microsoft they are `connect_microsoft`, `microsoft_link_status` and `disconnect_microsoft`. For Google they are `connect_google`, `google_link_status` and `disconnect_google`. Each set has a tool named for connecting, one for link status and one for disconnecting.